**Reporting a tool-call failure in a Claude MCP connector**

A tool-call failure happens when a Model Context Protocol (MCP) connector is connected in Claude but one of its tool calls fails. It has no `ofid_` reference ID, the identifier that claude.ai gives for connection and sign-in failures. A report to Anthropic on the `anthropics/claude-ai-mcp` GitHub issue tracker should include these details instead:

- the tool name
- the time of the failure in UTC
- the connector URL